While preparing a tile distributor for a new data setup, a developer at a sales-email drafting company notices an ID starting with `uprof_` already stored in the distributor's account row. Her checklist says the next step is to create a profile.

The new setup is Enterprise Frontier Safeguards (EFS), a beta feature (Preview on Google Cloud) on Claude Models on Google Cloud (Google managed). That ID identifies a user profile, the record each end customer has and whose ID is sent on every request made for them. The standard create call, which makes a profile and marks it as eligible together, is written for new end customers.

An existing profile changes the step: she marks that profile as eligible and creates nothing new. Before sending the distributor's requests, she retrieves the profile and confirms that `programs.efs.status` is `active`.